Claude Sonnet 5 trails the whole current lineup on reliable knowledge cutoff, the date through which a model's knowledge is most extensive and reliable.

| Model | Reliable knowledge cutoff |
| :---- | :---- |
| Claude Sonnet 5 (legacy) | January 2026 |
| Claude Fable 5.2 | June 2026 |
| Claude Haiku 5.5 | June 2026 |
| Claude Opus 5.6 | October 2026 |
| Claude Sonnet 5.6 | October 2026 |